**Connecting Claude Code to an MCP server that requires a Bearer token**

Some remote HTTP servers for the Model Context Protocol (MCP) expect a Bearer token. Claude Code accepts the token as part of the command that adds the server. Write it as the quoted string `"Authorization: Bearer your-token"`, substituting your own value, and place it after the `--header` option:

```bash
claude mcp add --transport http secure-api https://api.example.com/mcp \
  --header "Authorization: Bearer your-token"
```